**How do I recognize a task where Claude should drive my tools from code?**

Look for one of three shapes, the cases where the Claude API's programmatic tool calling is particularly useful:

- **Large data processing.** Tool results are bulky, and code can filter or aggregate them before they reach Claude's context.
- **Multistep workflows.** Tools get called serially or in a loop. Claude isn't sampled between the calls, which saves tokens and latency.
- **Conditional logic.** The next step depends on an intermediate tool result, and the script makes that decision.

A task such as querying sales for three regions and reporting the top earner combines looping with aggregation. The feature requires the code execution tool, version `code_execution_20260120` or later.